Subscribing to one's own stream is not possible in the Zoom Meeting SDK for Windows, and the error for it is 30, `SDKERR_SHARE_CANNOT_SUBSCRIBE_MYSELF`. The Zoom plugin's error table separates other sharing failures by cause. No raw data from sharing is 29 (`SDKERR_NO_SHARE_DATA`), no sharing at all is 22 (`SDKERR_MEETING_YOU_HAVE_NO_SHARE`), and a current user who is not the presenter is 21 (`SDKERR_MEETING_NOT_SHARE_SENDER`). Disabled annotation gives 24, `SDKERR_MEETING_ANNOTATION_IS_OFF`, and incorrect `ViewType` parameters give 23, `SDKERR_MEETING_VIEWTYPE_PARAMETER_IS_WRONG`.